**One channel through a Claude Tag settings sync, row by row**

Suppose a repository holds the Slack settings for Claude Tag, and a job applies them with the Claude Tag API (beta, Claude Enterprise organizations only). The configuration is keyed by Slack's own IDs, here workspace `T01ABCD2EFG` and channel `C05HJKL6MNP`. The job finds the channel by those IDs, and would set it up if it were missing. It then compares the stored values with the configuration.

| Setting | Stored | Declared | Action |
|---|---|---|---|
| `guest_policy` | none | `restrict` | Send |
| `instructions` | some text | none | Clear |
| `enabled` | `false` | none | Clear |
| Reply mode | a value | none | Omit |

Differing values are sent, and undeclared ones are cleared with `null`. Reply mode, which sets how Claude takes part in a channel, can't be cleared, so the job omits it unless the configuration declares one.

Three kinds of change need a check before any write. The guest policy sets what Claude does while a Slack guest is present, and changing it can end running sessions. Clearing a stored `false` can turn Claude on. Clearing a `restrict` guest policy can let Claude answer with a guest in the channel. The first two apply here. Once they are accepted, the Python SDK request is:

```python
client = anthropic.Anthropic()

channel = client.beta.organization.claude_tag.slack_channels.update(
    "slch_011CZkZmRt4vNq8sHbYw2KdX",
    settings={
        "guest_policy": {"type": "restrict"},
        "instructions": None,
        "enabled": None,
    },
)
```

A second exception involves an environment that is a restricted runner pool, which only some members may use. If the API refuses an environment with `runner_pool_restricted`, it stores nothing from that request. The job resends the other settings and reports the environment difference to an organization owner.